**Logging in and out without opening a session**

Before pairing with a colleague, Noor wants her error-tracking tool authorized. Her habit has been to launch Claude Code, open the server menu, log in, and quit again, which feels roundabout when she is already in a terminal.

The `claude mcp login <name>` command removes the detour. It runs the OAuth flow of a configured MCP server, an external tool that Claude Code connects to through the Model Context Protocol, straight from the shell. She doesn't need the `/mcp` panel inside a session. For her server named `sentry`:

```bash
claude mcp login sentry
```

When she later wants to switch accounts, she clears the stored credentials with `claude mcp logout <name>`:

```bash
claude mcp logout sentry
```

The server has to be configured already, and a claude.ai connector has its own separate steps for authorizing again from the shell.